**I thought Claude Compliance API integrations were only for Claude Enterprise. Our developers build on Claude Platform. Is Sumo Logic useless to us?**

No, that assumption is too narrow. The Claude Compliance API, which lets security tools read Claude activity, is available to Claude Enterprise plans and to Claude Platform customers. Sumo Logic's integration handles both: it brings Claude Enterprise activity logs and Claude Platform activity logs into the Sumo Logic Intelligence Operations Platform. There you get real-time monitoring along with automated detection, investigation, and response.

Keep one limit in mind. For Claude Platform, the Compliance API supplies activity feed events such as member and workspace changes, API key creation, and file downloads. Prompts and model responses from Claude Platform are not available through it.